Before switching an ATAC-seq analysis to a newer pipeline release, two steps are advised: look through the GitHub releases page for breaking changes, then change the version given in each command, such as `-r 2.1.2`. That advice concerns nf-core/atacseq, whose version 2.1.2 is documented at https://nf-co.re/atacseq/2.1.2/. It comes from the pipeline reference bundled with the nextflow-development skill, part of the bio-research plugin in anthropics/knowledge-work-plugins on GitHub.